**Q: If the Claude API returns 200 for my compacted history on a fallback model, is everything intact?**

Not necessarily. A 200 shows that the block was accepted. The signed `compaction` block that on-demand compaction returns (beta `compact-2026-09-04`) is a portable summary: every model supporting the beta takes it, and later requests may send a different `system` or `tools`.

The thinking in your kept turns, the messages appended after the summarized range, faces a stricter test. It verifies only if the fallback model can read it, every compaction request since it was produced ran on a model with preserved thinking, and `system` and `tools` match the compaction request's (an unreferenced `defer_loading: true` tool excepted). Send the beta header on every request that carries the block.